An intern asks Nadia, who administers the team's GitHub account, for a credential so that an agent can work on an open-source project. Nadia wants to know how much access the experiment needs. In Claude Managed Agents (beta `managed-agents-2026-04-01`), the `github_repository` session resource takes a GitHub token in its `authorization_token` field. For a public repository such as `anthropics/claude-cookbooks`, a fine-grained personal access token with public-repo read access is enough.

The intern keeps the token in the `GITHUB_TOKEN` environment variable and passes it along in Python:

```python
GH_TOKEN = os.environ.get("GITHUB_TOKEN")

resources = [{
    "type": "github_repository",
    "url": "https://github.com/anthropics/claude-cookbooks",
    "authorization_token": GH_TOKEN,
    "checkout": {"type": "branch", "name": "main"},
}]
```

That list goes to `client.beta.sessions.create`, on an Anthropic-hosted `anthropic_cloud` environment, since self-hosted sandboxes don't clone GitHub repositories.